Long sessions in a screenwriting assistant get condensed by a background job: older scenes become a summary while the latest exchanges stay word for word. The team, running Claude Mythos 5.1 on the Claude API, keeps looking for a refactor that leaves earlier reasoning intact.

Under preserved thinking, a `thinking` block stays valid only while everything sent before it is unchanged. Keep-tail compaction and background compaction have no natural append-only form (one that only adds to the history) without the `compact-2026-09-04` beta for on-demand compaction. Its models and platforms are listed on the Compaction and preserved thinking page, which should be checked first.

Where the beta is unavailable, the deliverable is a decision instead of a code fix. The team measures what the compaction costs in lost reasoning, sets `prefix_mismatch_behavior` explicitly to `"error"` or `"drop_block"`, and logs the mismatches. `"error"` cannot run in production while that cause persists.